**For client developers: what carries over to a self-hosted server**

Suppose your client code already attaches repositories to Claude Managed Agents sessions using the requests in the "Accessing GitHub" guide, and your organization is moving toward self-hosted Claude Managed Agents. Here is what to expect on the Git side.

**Getting in.** Access has to be requested from your Anthropic account team. If your Claude Console organization already has access, sign in to the Claude Console and switch to that organization.

**Requests you can keep.** The requests in "Accessing GitHub" work on your own server. That covers attaching a repository to a session and rotating its access token, so there is no separate set of calls to learn for either job.

**Where the token goes.** Your client supplies the token, but the agent's sandbox never holds it. Your server relays Git traffic between the sandbox and the host and inserts the token in transit.

**What to ask of your network team.** Because the server makes that connection directly, `HTTPS_PROXY` plays no part in Git traffic. The network has to permit the connection from the server to the Git host.

**What agents can't do.** Four Git capabilities are unavailable:

- connecting over SSH
- using Git LFS
- pushing tags
- deleting branches

A workflow that ends with the agent tagging a release or removing its working branch needs that step handled some other way. Compare each repository you plan to attach with the Git settings and limits for self-hosted Claude Managed Agents.